**Q: MCP Inspector CLI refused my `servers/add` with `-e`. No `--config` involved. What else blocks it?**

Check whether the Inspector's secret store is in-memory. When the CLI writes the catalog (the list of saved servers), `env` values and client secrets go to the secret store. If that store exists only in memory, the secrets would be gone as soon as the CLI run exits, so the Inspector refuses the write. Two kinds of write are affected: any that supplies `-e` values, and a `--rename`. Both of these commands are refused under an in-memory store:

```bash
mcp-inspector --cli node build/index.js -e API_KEY=secret --method servers/add --server my-server
mcp-inspector --cli --method servers/edit --server my-server --rename my-renamed-server
```